**A required check that waits on a non-default branch**

A GitHub pull request into a branch other than the default one can sit with a required check waiting. One cause is that the pull request contains no covered file: on such branches, no check is reported for it. This is how Claude Approvals, the check that reports who still has to approve, behaves once its policy is enforced. Enforcement extends to pull requests into non-default branches too, so write down every branch whose merges should be gated before making the switch.